**Where do SDK tracing and API tracing overlap on Claude Platform?**

*I assumed token counts could only come from the API side.*

That assumption is mistaken: token usage is captured by either kind of OpenTelemetry tracing. SDK tracing (set up in code with the Anthropic SDK) and API tracing (set up in the Claude Console or with the Admin API) share four things:

- Messages API requests
- Message Batches API requests
- Sessions API requests
- Token usage

If those four are all you need, choose on other grounds. SDK tracing needs no permission but covers only clients using the SDK. API tracing needs Admin and covers any client. Running both together captures the same four as well.